Twenty changes from a mobile app team have been waiting to merge for an hour, and a developer is ready to announce that the whole pipeline is down.

The fictional example merge-queue reference in Anthropic's On-Call Kit (anthropics/oncall-kit) asks one question before that conclusion: is the head stuck? The head is the pull request (PR) at the front of the queue. A merge queue processes PRs in order, so a single unmergeable PR in first position holds up everything behind it, and the result looks like a systemic stall even though only one PR is at fault.

The check has two parts. The developer looks at the head PR's own status, and then at how long it has held that position. This is the second of the reference's four ordered first checks, after comparing depth with throughput.